Students using Rafael's tutoring site click "explain" and then stare at a spinner until Claude's whole answer lands at once. Several assume the page is broken and reload it.

Streaming on the Claude API addresses this. The API sends the reply as it's generated, as a series of events that each carry the next piece of text or tool input, and the application shows each piece on arrival. Students start reading at the first token instead of waiting for the last. The wait feels shorter even when the total time stays the same, and an application should stream whenever a user watches the reply arrive.

One limit applies: streaming only helps once output is being emitted. With thinking on, the thinking `display` field defaults to `"omitted"`, so the screen stays empty until the model finishes thinking unless Rafael sets it to `"summarized"`.